Refreshing tokens shows how conflicting guidance gets settled for signing in with Claude, a Beta Service. Sign-in has its own refresh rules, which replace the general ones written for billing connections. The same order applies to endpoints, client authentication, token requests, lifetimes and redirect URIs: on any difference, a sign-in request follows the sign-in rule. The general guidance, shared with Linked billing and also home to its separate billing scopes, is the reference called "OAuth endpoints and parameters".